**The wildcard warning in Claude Code's non-interactive mode**

With text output in non-interactive mode, Claude Code prints the full "has a wildcard before the rest of the command" warning on stderr. It names the `Bash` allow rule and gives its source in parentheses, beginning like this:

```text
Permission allow rule (.claude/settings.json): Bash(git -C * status *) has a wildcard before the rest of the command
```

The source can be a settings file path or the `--allowed-tools` flag itself. A `claude-settings-<hash>.json` path that doesn't exist on disk stands for an inline `--settings` value, so correct the JSON you pass to that flag.